An HR software vendor has a script that lists its Claude Console members using an Admin API key. A developer extends it to invite new hires and to manage service accounts, expecting the same key to cover everything.

It won't. In Claude Platform's Admin API, the service-account, federation-issuer, and federation-rule endpoints accept only an access token with the `org:admin` scope. By default, sensitive actions in a Claude Console organization, such as inviting a member, have the same requirement.

The developer needs a user with the admin role to obtain the token. For the script, `ANTHROPIC_AUTH_TOKEN` holds the token and `ANTHROPIC_API_KEY` must be unset, because the SDK sends the API key when both are set. The invite then looks like this in Python:

```python
client = anthropic.Anthropic()

invite = client.organization.invites.create(email="user@example.com", role="developer")

print(f"status: {invite.status}")
```